`main.log` is the log file that Claude Desktop writes when it is connected to Claude for Government. Its path depends on the operating system:

- macOS: `~/Library/Logs/Claude-3p/main.log`
- Windows: `%LOCALAPPDATA%\Claude-3p\logs\main.log`
- Linux: `~/.config/Claude-3p/logs/main.log`

Linux has one exception. Until the app is configured, the log is written to `~/.config/Claude/logs/main.log` instead.